**I'm building a scorecard for reviewers of Agent Skills. Which columns belong on it, and what question should each one ask?**

Use five columns, each serving as an approval gate before the Skill is deployed:

| Dimension | Question for the reviewer |
| --- | --- |
| Triggering accuracy | Does it activate on the right queries and stay inactive on unrelated ones? |
| Isolation behavior | Does it work correctly by itself? |
| Coexistence | Do other Skills degrade once it is added? |
| Instruction following | Does Claude carry out its instructions accurately? |
| Output quality | Are the results correct and useful? |

Filling in the card takes evaluations of the Skill alone and evaluations alongside your existing Skills, since isolation behavior and coexistence are measured under different conditions.